**Keyboard shortcuts as a workaround for awkward controls**

Suppose a desktop agent struggles to pick an item from a dropdown or to move a scrollbar with the mouse. The suggested fix is a change to the prompt: tell the model to work with keyboard shortcuts. Dropdowns and scrollbars are examples of interface elements that Claude models, Claude Opus 5.5 among them, can find difficult to handle through mouse movement. The advice belongs to Claude's computer use tool, the Claude API feature that provides screenshots plus mouse and keyboard control of an environment your application runs.